**Select an organization** is the Linked billing approval screen where a person picks the Claude organization to link to an app. In this Claude API beta, the screen is skipped when the person belongs to just one Claude Platform organization; an organization with only a Claude subscription is not counted. Someone in several organizations can see the screen even if only one is able to link, and it then lists those that can't link as well.